**We're dropping the Anthropic SDK and calling the Claude API directly over HTTP. What long-request protections do we lose?**

Two. First, the SDK validates that a non-streaming Messages API request isn't expected to exceed a 10-minute timeout. Second, it sets a socket option for TCP keep-alive. In a direct integration you can set TCP socket keep-alive yourself, which can reduce the impact of idle connection timeouts on some networks, though not necessarily on all of them. For requests that may run long, especially over 10 minutes, use the streaming Messages API or the Message Batches API rather than a non-streaming call with a large `max_tokens`.